# Briefing: what scan-plugins does with its default settings

This briefing covers the default inputs of `scan-plugins`, a GitHub Action in the `anthropics/claude-plugins-community` repository that has Claude review external plugin marketplace entries for policy and safety problems.

| Input | Default | Purpose |
|---|---|---|
| `marketplace-path` | `.claude-plugin/marketplace.json` | The marketplace file |
| `base-ref` | PR base / push `before` / `origin/main` | What changes are measured against |
| `scan-all-external` | `false` | Nightly full-sweep mode |
| `policy-prompt` | bundled `policy/prompt.md` | The review prompt |
| `allowed-hosts` | `github.com gitlab.com bitbucket.org` | SSRF allowlist |
| `model` | `claude-opus-4-8` | The model that reviews each plugin |
| `scan-timeout-secs` | `300` | Timeout for each request |

**Target selection.** With nothing overridden, the action looks in `.claude-plugin/marketplace.json` for external entries that differ from the base ref. Setting `scan-all-external` to true widens the run from changed entries to all external ones, a mode intended for nightly use.

**Fetching.** Each target's pinned commit is fetched into an isolated temporary directory. The `allowed-hosts` list guards against server-side request forgery (SSRF), and it names three hosts unless it is changed.

**Review.** The policy prompt and the plugin's files go to `claude-opus-4-8` unless `model` names another model. An organization can substitute its own prompt by pointing `policy-prompt` at a file in its repository.

**Timing.** The 300-second limit applies per request and not per plugin. A large plugin takes several requests, each with its own timeout.